Seeing that a hook had misbehaved while a background session sat waiting on a permission decision got easier in Claude Code v2.1.248. Earlier, the session's row in agent view (the research-preview screen behind `claude agents`) displayed the pending request and nothing more. The release added the schema error and the name of the hook event to the row in cases where the invalid answer was printed by a `PreToolUse` or `PermissionRequest` hook.